**The `pdf-editor` example in skill-creator**

`pdf-editor` is an example skill that Anthropic's skill-creator skill (financial-analysis plugin, `anthropics/financial-services` repository) uses to show when a script belongs in a skill. The example skill handles queries like "Help me rotate this PDF." Analyzing that query shows that rotating a PDF requires rewriting the same code each time. The conclusion is that a `scripts/rotate_pdf.py` script would be helpful to store in the skill, inside `scripts/`, the directory for executable code.